A contract-drafting tool built on the Claude API proposes a clause, then waits while a lawyer reads it. Replies often arrive after a long pause, and by then the earlier conversation is billed as fresh input again.

The 1-hour prompt cache duration is meant for loops like this one, which wait on humans between turns. Prompt caching reprices repeated input to a low cache-read rate, but only while the cached entry is alive. The longer duration has a higher entry price: it writes at 2x base input price, compared with 1.25x for the default duration. It therefore pays only through the cache misses it prevents. If lawyers usually answer within the hour, those avoided misses can cover the extra write cost. If they tend to return after more than an hour, the entry has expired anyway and the 1-hour duration costs more than the default.